**Where the app was installed from matters on Windows**

Before his first week at a logistics firm, Kwame set up his Windows PC by getting everything from the Microsoft Store, Claude Desktop included. His SSH session to the team's server now stops with `Kerberos isn’t supported`, even though his OpenSSH client is current.

The message means that Claude Desktop is using its own built-in SSH client instead of Microsoft's OpenSSH client. For anyone with a Microsoft Store install, the first step toward Microsoft's client is to replace that install. Kwame should install Claude Desktop with the download buttons on the Desktop page, so that Desktop can use Microsoft's OpenSSH client for SSH sessions.

He also needs a suitable client version. In PowerShell, `ssh -V` has to show `OpenSSH_for_Windows_` and 9.4 or later. After that check, he quits Desktop and opens it again.